Serval is available through Claude Marketplace. Organizations that are eligible can put a portion of their Anthropic commitment toward the purchase of this Claude-powered service management platform. The option depends on eligibility and covers a portion of the commitment. The listing directs prospective buyers to contact the team to find the right path for their organization.